Aisha hand-edits the JSON and Markdown files of her Claude plugin and has been checking them by rereading each one for stray commas. She wants a faster way to learn whether they parse before she shares the folder.

Claude Code includes a check for this, available if she has it installed. From the parent of the plugin folder, here a folder called `expense-reports`, she runs:

```bash
claude plugin validate ./expense-reports
```

When the manifest (the `.claude-plugin/plugin.json` file that identifies the plugin) and any component files parse, the command prints `✔ Validation passed`. When they don't, it names the field to fix, so she can go straight to the problem and run it again.

A pass shows that the files parse. Measuring whether the skills improve Claude's output is a separate step, done with eval cases and `claude plugin eval` in Claude Code.